There is no way to recover a telemetry destination in the Claude API once it has been deleted. Reading it no longer works, it no longer appears when destinations are listed, and restoring it is not possible. The call with this permanent effect is Delete a Telemetry Destination, a beta organization endpoint reached at `DELETE /v1/organizations/telemetry_destinations/{destination_id}`, which removes a span-receiving destination together with its list of workspaces.